The Users endpoints in Anthropic's organization API manage the members of an organization. There are four of them, and all sit under the path `/v1/organizations/users`. List Users returns the organization's members, Get User retrieves one member by user ID, Update User changes a member's organization role, and Remove User takes a member out of the organization.

```
GET    /v1/organizations/users
GET    /v1/organizations/users/{user_id}
POST   /v1/organizations/users/{user_id}
DELETE /v1/organizations/users/{user_id}
```